A developer building a garden-design assistant notices that conversations from months ago are still readable in his Claude Managed Agents workspace. He had pictured transcripts vanishing once a conversation ended, and he wonders what happens to them when he runs a memory cleanup.

The transcripts are there by design. Managed Agents sessions are stateful resources, and their transcripts persist until he deletes them. His cleanup is a dream, a research preview job that reads a memory store plus past session transcripts and writes a new, reorganized store without deleting its inputs. Dreams are not eligible for zero data retention (ZDR), with one exception: self-hosted Managed Agents under Legacy ZDR. To clear out old transcripts, he deletes the sessions himself. He should wait until any dream using them has ended, because deleting an input session mid-run makes the dream fail with `input_session_unavailable`.